**Submitting work while your worker host is down for maintenance**

Work submitted to a self-hosted environment in Claude Managed Agents (beta) can wait for a worker to come back. Anthropic keeps the session queued rather than failing it when nothing is connected, and a worker claims it from the queue later. In Python, the session is opened with `client.beta.sessions.create` and given its task with `client.beta.sessions.events.send`. Here `agent_id` and `environment_id` hold your agent's and environment's IDs.

```python
import anthropic

client = anthropic.Anthropic()

session = client.beta.sessions.create(agent=agent_id, environment_id=environment_id)

client.beta.sessions.events.send(
    session.id,
    events=[{
        "type": "user.message",
        "content": [{"type": "text", "text": "Write today's date to date.txt."}],
    }],
)
```